Some of the thumbnails in Yuki's classroom dashboard come out sideways, and she also needs each frame's size and origin before she can file it. Her program receives raw video on a Linux server.

The frame object describes itself. `YUVRawDataI420`, the I420 raw video class of the Zoom Video SDK for Linux, includes these metadata and reference-counting methods, according to the API reference in the Zoom plugin from Anthropic's `knowledge-work-plugins` repository:

```cpp
virtual unsigned int GetStreamWidth() = 0;
virtual unsigned int GetStreamHeight() = 0;
virtual unsigned int GetRotation() = 0;  // 0, 90, 180, 270
virtual unsigned long long GetSourceID() = 0;
virtual unsigned long long GetTimeStamp() = 0;
virtual bool IsLimitedI420() = 0;

// Reference counting
virtual bool CanAddRef() = 0;
virtual bool AddRef() = 0;
virtual int Release() = 0;
```

For the sideways pictures, Yuki reads `GetRotation()`, whose values are 0, 90, 180 or 270. `GetStreamWidth()` and `GetStreamHeight()` give the dimensions, while `GetSourceID()`, `GetTimeStamp()` and `IsLimitedI420()` supply the remaining metadata. Reference counting goes through `CanAddRef()`, `AddRef()` and `Release()`.